A joke-workshop app for stand-up comics holds a fallback credit token from an earlier call and wants to use it on the retry. A newly merged default now puts `resumption` on every outgoing request, and the retry fails with a 400 `invalid_request_error` whose code is `resumption_token_required`.

The code's name suggests hunting for a missing token, but the fix here is to remove something. In the Resumable Messages beta (header `resumption-2026-10-08`), this code also covers a request that has a fallback credit token and no resumption token. A fallback credit token comes from a request made without Resumable Messages, so its retry has to be sent without `resumption` as well.

The app should exempt retries that carry a fallback credit token from the new default, then send the retry again.